**Q: Customer-research skill in Anthropic's customer-support plugin: how do I call it, and when?**

Type the slash command followed by what you want researched:

```
/customer-research <question or topic>
```

The skill's description names four occasions for using it. The first is when a customer asks something you need to look up. The second is when you are investigating whether a bug has been reported before. The third is checking what was previously told to a specific account, and the fourth is gathering background before you draft a response. For example, the bug case could be entered as:

```
/customer-research Has this bug been reported before?
```